**`localhost` addresses and servers added by URL**

`localhost` URLs, such as `http://localhost:3000/mcp`, can't be reached when an MCP server is added by its URL on claude.ai or in the Claude desktop app. With that method Claude makes the connection from Anthropic's infrastructure over the internet, not from the developer's own computer. The rule covers the desktop app too, even though that app is installed on the same machine as the server. Such a server needs a public HTTPS URL or a tunnel first.